**What does `requires_action` mean on a Claude Managed Agents idle event, and how should it affect my TypeScript stream loop?**

It means the session is waiting on your client, so the turn isn't finished and you keep streaming. The value appears in `event.stop_reason.type` on a `session.status_idle` event. Any other stop reason ends the loop, and so does a `session.status_terminated` event. With the beta session stream:

```typescript
loop: for await (const event of stream) {
  switch (event.type) {
    case "session.status_idle":
      if (event.stop_reason.type !== "requires_action") break loop;
      break;
    case "session.status_terminated":
      break loop;
  }
}
```

The `loop:` label lets `break loop` leave the `for await`, whereas a plain `break` leaves only the `switch`. If the stream closes before you read a turn-ending status, reconnect.